**Q: Python, Messages API. How do I get all the tool calls out of Claude's response, not just one?**

Filter the response's content by block type. Each tool call is a block whose type is `tool_use`, and one response can hold several of them:

```python
calls = [b for b in resp.content if b.type == "tool_use"]
```

Here `resp` is Claude's response, and `calls` ends up as a list of every tool call in it. Each item has an `id`, a `name` and an `input`. Your loop needs the full list because every call must get its own `tool_result`. Reading only the first block leaves the other calls unanswered, and the API rejects the request.